For a Windows developer, the place where `ant auth login` ran is also the place to run the program that calls the Claude API, because that is how the program finds the sign-in. The `ant` CLI can be installed on Windows by running `curl -fsSL https://platform.claude.com/install/ant.sh | sh` in a Linux environment, and a sign-in made in that environment calls for running the code in it too. The environment is Windows Subsystem for Linux (WSL).